**Removed from the directory, still a member**

Leila removed a contractor from her division's user directory, yet the contractor still appears as a member of the company's Claude organization. She suspects the removal never arrived.

The Compliance API can show what happened. In `GET /v1/compliance/activities`, a `scim_user_deleted` activity records that a user provisioned through SCIM directory sync was deleted. Leila should read its `retained_by_another_directory` field. A value of `true` means the deletion did not remove any of the user's organization memberships, because another SCIM directory still lists that user.

The field is an optional boolean that may be `null`. It is `null` or absent in three cases: the deletion removed a membership, the user had no membership to remove, or the outcome was not determined. An empty value alone therefore doesn't prove that a membership was removed.